A freelance developer has a client who wants incoming supplier emails read, categorized and summarized. She has drawn three boxes on a whiteboard, one AI agent per box, and is about to start building all three.

Anthropic suggests a cheaper experiment first. In its March 2026 article "Common workflow patterns for AI agents—and when to use them", the tip for sequential workflows (tasks run in a fixed order, with each stage passing results to the next) is to first try the pipeline as a single agent, where the steps are just part of the prompt.

For her, that means one prompt describing the reading, categorizing and summarizing in order. If the result is good enough, she has solved the problem without additional complexity. Anthropic's advice is to split into a multi-step workflow only when a single agent can't handle the task reliably.